**We're migrating to a newer Claude model. My plan was to save our current model's responses as the expected answers and score the new one against them. Any problem?**

Don't do that. A migration is the worst setting for model-derived gold, meaning reference answers taken from a model's outputs. With gold from the incumbent, the model you run today, the incumbent looks best by construction, since the scoring measures similarity to its own responses. The successor loses points for every stylistic difference, whether or not its answer is right. The rule is firm: never use model A's outputs as gold when the question is A versus B. Your planned comparison would be tilted toward staying put before the first case ran.